Ingrid is writing the rollout checklist for a second data center. The first site's list has one certificate step, which adds the corporate certificate authority (CA) so git works through the inspecting proxy. The new site will also place its runners behind a self-hosted Agent Proxy, and she assumed the same step would cover it.

Her checklist needs another entry. In a Claude Code self-hosted environment, which runs cloud sessions on runners inside the organization's network and is in public beta on Team and Enterprise plans, a runner behind a self-hosted Agent Proxy also needs to trust the proxy's CAs. That requirement comes on top of trusting a private CA for Anthropic-managed git, which is done through the host's system certificate store or a `GIT_SSL_CAINFO` PEM file. Ingrid adds a separate item for the Agent Proxy's CAs and applies it to every runner that sits behind that proxy.